**A discussion with eighty replies**

Hannah leads a platform team. A long Slack discussion in a general engineering channel has settled on a fix, and she wants Claude to take it over. Forwarding eighty replies isn't practical, and she wants her own team to see the outcome.

Claude Tag accepts a thread's link for this. Hannah pastes the link in her team's channel with a prompt:

```text
@Claude read the thread linked below and take over the fix it describes. Post your plan here before changing anything.
```

Claude works in the thread where she pasted the link, not in the linked one. It therefore uses her team channel's connections, and that channel can see the result. Claude must be a member of a linked public channel to read the thread, and it reads a private channel's threads only from inside that channel.